A backend developer at a tutoring company has an endpoint that will receive event notifications from Zoom, and she wants her server to check the signature on each incoming message before acting on it. She needs to know which setting her environment file has to carry.

The webhooks skill of the Zoom plugin, a partner-built Claude plugin in the anthropics/knowledge-work-plugins GitHub repository, answers this in its environment-variable reference. A webhook is an event message that Zoom sends to an app's endpoint. Among the standard `.env` keys, `ZOOM_WEBHOOK_SECRET` is the one marked required. Its purpose is HMAC signature verification for webhook payloads, meaning the signature check uses this secret as its key.

```
ZOOM_WEBHOOK_SECRET=<your Secret Token>
```

She fills it with the Secret Token from Zoom Marketplace, under Event Subscriptions, and keeps the value in server-side secret storage only.